Can a forward proxy see the connect token and setup token of a Claude Enterprise MCP tunnel, and issue requests of its own to your MCP servers? It gains both abilities under one configuration: the proxy intercepts TLS and the tunnel client has not been exempted. That configuration is the choice to inspect all connections.